An engineering manager worries about reference material that goes out of date. Her team once kept an internal cheat sheet for Anthropic's API, and it was wrong within a few months. Before she tells the team to rely on another helper, she wants to know whether it will rot the same way.

The helper in question is the claude-api skill, a set of knowledge that guides Claude in writing Claude API code. Anthropic says the skill stays current as its SDKs, the software development kits for calling the API, change. In Anthropic's words, "When a new model is released or the API gains a feature, Claude already knows." On that account, new model releases and new API features are covered as they arrive.